A film festival's programming tool downloads distributors' pages with a brittle script and passes the text to Claude. The developer would rather delete that script, and wants to know who sees the requests afterward.

The web fetch tool (`web_fetch` on `/v1/messages`) in the Claude API returns fetched web content in the API response. Three limits apply.

First, `web_fetch_20260209` and later versions use dynamic filtering, which relies on code execution. They are eligible for zero data retention (Legacy ZDR or the beta EFS ZDR) only when the tool definition turns filtering off:

```json
"allowed_callers": ["direct"]
```

Second, no version of web fetch is HIPAA eligible, with or without that field. Third, the fetched sites follow their own rules. Even under ZDR, website publishers might retain request data, such as fetched URLs and request metadata, according to their own policies.